An engineering manager's team uses Claude Code on a cloud provider through the company's LLM gateway. She has learned that these sessions don't fetch feature flags from Anthropic and rely on defaults that come with the installed version. She spends an hour looking through the gateway's options for a way to freeze those defaults.

The control she needs is the Claude Code version pin. The flag defaults are part of each release, so keeping developers on one tested version keeps the defaults the same. She asks the administrator to set `requiredMaximumVersion`; an organization that hands out Claude Code through its own channel uses `DISABLE_UPDATES` for this. The pin does the same job for sessions with telemetry turned off. Before it is raised, the administrator reads the new release's changelog entry and tests that release against the gateway.